At her day job, Rosalind has an AI assistant join every video call and email her a summary. She is about to attend her first Model Context Protocol (MCP) interest group meeting and plans to bring it along.

She needs to leave it out. Every MCP working group and interest group meeting must use the official Google Meet transcription as its only automated record. Third-party AI notetakers and meeting bots are not permitted, under the MCP Code of Conduct.

Rosalind still has a way to catch up afterward. Each meeting's notes must be published within 48 hours to the meeting's GitHub Discussion in the Meeting Notes category. Before the call, she should make sure that her notetaking tool will not join the meeting on her behalf.